ISO 31700-1 Privacy by Design certification was achieved, as a world first according to an Anthropic customer story, by a customer support tool from a Canadian communications technology company. The tool runs on Fuel iX, the generative AI platform that the same company built for itself. It is the GenAI Customer Support tool from TELUS.